**Q: I thought Claude Code never put system messages in the middle of a conversation. So why would it need any handling for "role 'system' must precede an 'assistant' message"?**

It does put them there. Claude Code sends part of its reminder and attachment text as system messages inside the conversation, and the API can refuse the position of one with a 400:

```text
API Error: 400 messages.6: role 'system' must precede an 'assistant' message or end the array; ...
```

When that happens, Claude Code retries the request once and sends the same text as ordinary user messages. Related placement wordings from the API, such as `use the top-level 'system' parameter for the initial system prompt`, trigger the same retry. Claude Code has recognized the `must precede` wording since v2.1.280.